Suppose a service needs to rotate a repo's `authorization_token` in Claude Managed Agents (beta) but never saved the response from session creation. The update call has to name the specific `github_repository` resource, and that creation response was where its identifier first appeared. The value is not lost, because a second route exists: the same resource `id` is available from `resources.list()`.